`super().close()` waits for calls still in flight on a computer toolset driver, so it comes first in a `close()` override. In the Anthropic Python SDK, a driver is a subclass of the beta class `BetaAbstractComputerToolset20260801`, and the backend that reaches the desktop is closed only after that wait. The subclass's constructor forwards its options to the base class through `super().__init__(**options)`.

```py
from anthropic.tools.computer import BetaAbstractComputerToolset20260801

class MyDesktop(BetaAbstractComputerToolset20260801):
    def __init__(self, backend, **options):
        super().__init__(**options)
        self.backend = backend

    def close(self) -> None:
        super().close()  # first: it waits for calls in flight
        self.backend.close()
```